Ahmed, a graduate student writing simulation code, wants to see each of his Claude Code helpers in its own pane on screen. He asked for that layout in a plain terminal, and no teammates appeared.

He is using Claude Code agent teams (experimental, enabled with `CLAUDE_CODE_EXPERIMENTAL_AGENT_TEAMS=1`), where a lead session coordinates independent instances called teammates. The layout he wants is split-pane mode, which requires tmux or iTerm2. On macOS, Linux or WSL, he can check that tmux is installed and on his PATH:

```bash
which tmux
```

For iTerm2, the `it2` CLI must be installed and the Python API enabled in iTerm2 preferences.

If he has neither, the default in-process mode works in any terminal. Teammates then appear in the agent panel below the prompt input, where the up and down arrow keys select one and Enter opens it.